**Q: I wrote my first eval for a Claude Code plugin that does a fairly long task, and the runs get cut off before Claude finishes. Can I give them more room?**

Yes. A `claude plugin eval` run has two default limits: 10 turns and 300 seconds. A task that needs more than that hits the turn cap or times out.

Both limits are set in the case, which is one test prompt plus its graders. Raise `max_turns` when runs hit the turn cap, and raise `timeout_seconds` when they time out. If you're worried about what longer runs will cost, use the `--max-cost-usd` flag as the cost ceiling rather than keeping these per-run limits tight.